**Q: Two things I need to check before upgrading the Anthropic Java SDK. What does the client do with a streamed event whose name it doesn't know? And did anything change for Google Cloud around the same time?**

A: Both changed in version 2.74.0, released on 2026-10-20. In that release, the Anthropic Java SDK client began yielding server-sent events (SSE) that have unrecognized event names, so from 2.74.0 on, such events are yielded to your code.

On the Google Cloud side, the SDK's Google Cloud module switched to the v1 endpoints in 2.74.0 and gained the organization endpoint.